Before launching a recipe and meal-planning app, a developer wants to tune how much Claude reasons. He has run no tests yet and has only a hunch that the settings need work.

On Claude Platform, adaptive thinking lets Claude determine per request whether to think and how long. By default it thinks as much as the request and the model's default effort call for, effort being the setting for how often and how deeply Claude thinks. He should keep that default until his own tests show too much or too little thinking.

Four findings would justify a change:

* Long reasoning on requests that don't need it
* A fast, shallow answer to a request that needed care
* A conversation in which only some turns are hard
* A model that answers without thinking unless asked

If one appears, effort is the first control to adjust, followed by prompt guidance.